"Where does the code actually run?" asks a developer whose chemistry-tutoring agent writes small scripts to check students' calculations. So far the scripts have run on his laptop, which won't do for launch. He needs a sandbox, an isolated place for the agent's work to execute.

The answer depends on how he builds on Claude Platform. On the Messages API, the sandbox is bring-your-own: he supplies that environment himself, along with the tool loop. Claude Managed Agents, the prebuilt agent harness on managed infrastructure, gives him two options. One is a Linux container hosted by Anthropic. The other is a self-hosted sandbox. Since he has no servers that he wants to use for this, the Anthropic-hosted Linux container fits. A team that prefers to host the environment itself can still use Claude Managed Agents with the self-hosted option.